Dispatchers at a roadside-assistance company get quick suggested replies from `claude-opus-5-5` running in fast mode. The developer accepts that price for the main model but wants rescued requests, the ones another model answers after a refusal, to stay short and cheap.

Server-side fallback (beta on the Claude API, header `server-side-fallback-2026-07-01`) has per-entry settings for this. Each entry in the `fallbacks` field can carry its own controls:

- `max_tokens` or `output_config.effort` limits what that fallback model writes.
- `speed` set to `null` runs the attempt at standard speed and standard prices.

The speed setting matters because any attempt that runs in fast mode is billed under fast mode pricing. The developer sets `speed` to `null` and a small `max_tokens` on the backup model's entry, then confirms the result in that attempt's `output_tokens` in `usage.iterations`.